Each morning Devon, a marketing operations specialist at a publisher, checks a Campaigns folder for new strategy notes and starts each brief by hand.

A scheduled task in Claude Cowork can take over. Devon already has a custom skill, `/campaign-brief`, saved from an earlier task. To schedule it, he either opens Scheduled in the sidebar or asks Claude:

```
Set up a scheduled task for weekdays at 9 am: check Campaigns for new strategy-notes files and run /campaign-brief on each one, writing the brief and kickoff deck to a subfolder named for the campaign.
```

One condition applies. For a scheduled task to use a folder on his computer, the computer must stay on and awake with the Claude desktop app open, so that Claude can access the folder when the task runs at 9 am.